A game studio uses Claude Platform on AWS. Its tools programmer wants Claude to draft thousands of item descriptions overnight, but the snippet he found posts to `api.anthropic.com`, and he needs the address for the studio's setup.

A Message Batch, which processes many Messages API requests at once, suits the job. On Claude Platform on AWS he posts to `https://aws-external-anthropic.$AWS_REGION.api.aws/v1/messages/batches` with the headers `anthropic-version: 2026-10-21` and `anthropic-workspace-id: $ANTHROPIC_AWS_WORKSPACE_ID`, signing the request with AWS SigV4:

```bash
curl https://aws-external-anthropic.$AWS_REGION.api.aws/v1/messages/batches \
    -H 'Content-Type: application/json' \
    -H 'anthropic-version: 2026-10-21' \
    --aws-sigv4 "aws:amz:$AWS_REGION:aws-external-anthropic" \
    --user "$AWS_ACCESS_KEY_ID:$AWS_SECRET_ACCESS_KEY" \
    -H "x-amz-security-token: $AWS_SESSION_TOKEN" \
    -H "anthropic-workspace-id: $ANTHROPIC_AWS_WORKSPACE_ID" \
    -d '{"requests": [{"custom_id": "item-1",
          "params": {"model": "claude-opus-5-5", "max_tokens": 1024,
            "messages": [{"role": "user", "content": "Describe a rusty sword."}]}}]}'
```

The region is part of the host name, while the workspace ID travels in a header. The batch can take up to 24 hours.